# Worked Example: A Late Export and the Claude for Manufacturing Morning Report

Suppose a plant has set up its own trigger for the morning production report in the Claude for Manufacturing plugin, and last night's export has not arrived when the unattended run starts. The plugin's scheduling document describes how the run is written to behave.

**Choosing the dates.** An attended run might ask which date range to cover, or which export to use when several are present. Here nobody is available to answer, so the run takes the production-day range from the `## Plant context` block and says which it used. A run blocked on a question would produce nothing, which the document rates as worse than a partial report because nobody finds out until the meeting.

**Handling the missing file.** The run completes anyway and states at the top that the export did not land. The absence is treated as a finding, not an exception.

**Delivering the page.** Whether a scheduled, unattended session can publish at all is unverified, since no scheduled run has been observed publishing or updating an artifact. The component that the document calls the pulse therefore checks for the publish tools on every run. If they are absent, it falls back to the page in the conversation and says the dashboard was not updated.

**Running it again.** The export lands later and someone re-runs the report. The run is idempotent: a re-run for the same production day rewrites that day's report rather than appending a second one. The document expects re-runs like this, and also re-runs prompted by mistrust of the first result. Two reports for one day would leave the meeting arguing about which is right.